The "Prompt engineering techniques" module of the Claude Academy course "Claude with Google Cloud's Vertex AI" opens with a lesson titled Prompt engineering and then teaches four techniques. The lessons are Being clear and direct, Being specific, Structure with XML tags and Providing examples. It is the third module, placed after Prompt evaluation, and it ends with its own quiz.